A logistics company's PHP back office reaches Claude through Amazon Bedrock to draft shipment notes. The developer wants declined requests tried again on another model and hopes the SDK can handle it.

On `MantleClient` (Amazon Bedrock) and `Foundry\Client` (Microsoft Foundry), that retry has to be written by hand. The Anthropic PHP SDK's `RefusalFallbackMiddleware` retries `->beta->messages` calls, and these two clients have no `->beta` through at least SDK version 1.22.0. The code checks whether `stopReason` is `'refusal'` and resends with a second model. Bedrock model IDs take an `anthropic.` prefix, such as `anthropic.claude-opus-5-5`.

```php
$message = $client->messages->create(
    model: $primaryModel,
    maxTokens: 16000,
    messages: $messages,
);

if ($message->stopReason === 'refusal') {
    $message = $client->messages->create(
        model: $fallbackModel,
        maxTokens: 16000,
        messages: $messages,
    );
}
```